Duplicate deliveries are possible with Claude Managed Agents (beta) webhooks, so a handler needs a way to avoid processing one event twice. Keep track of the identifiers already seen, and drop any repeat, since it is a retry. The right identifier stays constant across all attempts and is unique to each event. It appears in two places with the same value: the `webhook-id` header and the payload's top-level `event.id`.